**What decides when a scheduled run asks for permission**

When a scheduled run in Claude Code Desktop stops and waits for approval, open that run's session and respond to the prompt there. Two sources of settings are in play for these sessions. One is the set of allow rules in `~/.claude/settings.json`. The other is chosen per task, at creation or later in an edit: the task's own permission mode.